A product manager for a fitness-coaching mobile app hears two things from her developers. The app cannot safely hold a confidential credential, and someone could grab the code that Zoom sends back after a user approves access. She asks whether the second problem can be solved given the first.

According to the PKCE guide in the partner-built Zoom plugin (GitHub repository anthropics/knowledge-work-plugins), it can. PKCE, Proof Key for Code Exchange, prevents authorization code interception attacks without requiring a client secret. The app generates a random value of its own, the `code_verifier`, and sends Zoom only its SHA256 hash, the `code_challenge`, when it requests authorization. To turn the authorization code into tokens, the app presents the original verifier. Someone who intercepted the code does not have the verifier, so the Zoom OAuth server rejects the exchange.